**What the Claude for Foundation Models package can and cannot express**

Claude for Foundation Models is a Swift package that makes Claude available as a server-side language model inside Apple's Foundation Models framework. An app drives Claude with `LanguageModelSession`, the same API it uses for Apple's on-device model. Underneath, the package sends requests to Claude's Messages API.

That design sets the limit on its features. Apple defines the provider protocol that a server-side model conforms to, and the package surfaces the Messages API capabilities that this protocol can express. A Messages API feature with no representation in Apple's protocol cannot be reached through the package. The unavailable features include:

- prompt caching controls
- stop sequences
- batch processing
- the Files API
- token counting
- beta headers

The first item needs careful reading. Prompt caching itself does take place, since the package applies it automatically. The missing part is control over it: a Swift developer cannot set the cache TTL (how long cached content lasts) or choose where cache breakpoints go.

Features that Apple's protocol does represent carry over. `respond(to:)`, streaming, guided generation and tool calling work with Claude the same way they work with Apple's on-device model.

The whole integration is in beta. On the Claude API it is supported through the Messages API, with beta status, for all models, so no model offers it at a later stage than beta. The package targets the server-side language model API introduced in the OS 27 betas, and APIs might change during the beta.